A logistics dispatcher agent has fifteen tools, and its configuration file has grown to hundreds of lines of schemas. The developer wants one small file per tool.

`ant apply`, the CLI command (version 1.30.0 or later) that syncs Claude API resources with files, allows that split. Under an agent's `tools`, a path or glob names YAML or JSON files, not resources. The contents of each file, whether a single tool or a list of tools, are inserted into the list where the path appears.

```markdown
---
name: Dispatcher
model: claude-opus-5-6
tools:
  - type: agent_toolset_20260401
  - ./tools/*.json
---

You assign deliveries to drivers.
```

Location matters. With this agent at `agents/dispatcher.md`, the tool files belong in a subdirectory such as `agents/tools/`. A file placed directly in `agents/` would also be read as an agent, and `ant apply` refuses to insert such a file.